Who starts a long test job, remembers that it is still open, sits through the minutes it takes, and delivers its outcome to Claude? In each case it is the developer's application. The Claude Messages API measures no timeout and gives no report of running calls, so an agent with a build and a test run both in progress has to track the two itself and send each result once it is ready. This division of labor applies to async tools, where slow calls get an immediate `status: "running"` answer.